An insurance-claims triage agent on Claude Fable 5.1 starts out chatty and then runs step after step without a word. The developer papers over the gap with a rotating "Still working…" banner, even though the system prompt already requests a note before each tool call.

A better fix asks Claude for a real progress update, a short note between tool calls on what it found and what comes next. When a turn goes quiet despite the system prompt, keep a count of tool-calling steps that produced no update. After enough silent steps, send a turn-scoped system message that asks Claude for one.

With `thinking.display` set to `"updates"` on the Messages API, an update shows up as a thinking block that has text. Claude Fable 5.1 may write a short remark as a text block instead. The setting is in beta and needs `thinking-display-updates-2026-08-18` on each request.